A code-review bot draws a timeline of its work, and the developer wants a caption above each file read that explains why the file is being opened. He first tried generating captions from tool names, which produced labels too vague to help.

Claude's progress updates fit this layout. A progress update is a short note on what Claude found and does next, and the Messages API returns it as its own thinking block, placed right before the tool call that it introduces. Walking `response.content` in order, the app can treat a `thinking` block with text as the caption for the `tool_use` block that follows.

To get text in those blocks on a supported model such as `claude-fable-5-2`, set `thinking.display` to `"updates"` and send the `thinking-display-updates-2026-08-18` beta with every request. The setting is in beta, and Claude can skip an update.